**Which Claude Academy course suits a life scientist new to AI?**

Someone who works in the life sciences and has never used an AI tool can still start from scratch on Claude Academy. Bench scientists, computational scientists and clinical scientists all fall within the intended audience of one course there, which assumes no earlier experience with AI. That course is AI Fluency for Scientists (beta).